**Q: I use Claude Code daily and just want to skim the DevRel team's configs. How is claude-code-playground laid out for that?**

Most of it sits under the `claude-code/` directory of anthropics/claude-code-playground:

- `claude-code/hooks/` has hook examples, one folder per hook.
- `claude-code/claude-md/` has real `CLAUDE.md` files with commentary.
- `claude-code/settings/` has `settings.json` examples.
- `claude-code/workflows/` has end-to-end personal setups, one folder per person or workflow.
- `claude-code/mods/` has mods, which are plugins that change what Claude Code does or draw their own UI.

Skills are kept apart from these. They live in a top-level `skills/` directory, which holds reusable skills that are not in the official marketplace.